A combinatorialist sees several nice side lemmas in her run folder, roughly written, and wonders why no late round was spent tidying them up. Item (a) of the Escalation rule in `/math-proof:siege` (math-proof plugin for Claude Code) explains it. From round ESC_ROUND on, while no complete proof or refutation is in hand, every query must attack something: the missing statement, meaning the one unproved step of the chain; the [GOAL] claim itself; or a question whose answer would settle or strictly reduce one of them. Settling it for only part of the objects is not a reduction. Apart from a narrow allowance in the final two rounds, the judge does not spend queries writing up, polishing, re-deriving or verifying results that do not complete the [GOAL] chain. The proof-writing steps after the rounds do that work with their own query budget.